**Q: I administer Claude Code for our company. If a developer adds a `PreToolUse` hook in their own settings, doesn't that override the one I deployed?**

It doesn't. Claude Code merges hook entries across settings levels. User settings (`~/.claude/settings.json`), project settings (`.claude/settings.json`), and local settings (`.claude/settings.local.json`) add their own hooks without removing the managed ones. The developer's `PreToolUse` hook is added alongside yours, and your managed hook stays in place.

If you want to stop developers' hooks from running as well, turn on `allowManagedHooksOnly` in managed settings. That administrator setting blocks user, project, and local hooks. It has its own rules for plugin hooks and restricts other things too, so check what runs under `allowManagedHooksOnly` before you enable it.